A grant writer works on an office Debian machine and can't change its firmware settings. She wants Claude to take on long drafting jobs and assumes that the locked settings rule this out.

They don't necessarily. In Claude Desktop on Linux (beta), virtualization is optional for unified Claude, the new experience in which what Claude Cowork does is available from any conversation. With unified Claude, tasks run in the cloud, so virtualization isn't mandatory. It is needed only for Claude to run commands on her own computer.

She can recognize the new experience by a message box that doesn't show "Chat" and "Cowork" options. Other requirements still hold: Cowork needs a paid plan (Pro, Max, Ultra, Team or Enterprise), and the Linux machine needs about 25 GB of free disk space and at least 8 GB of RAM. Tasks that use local files or apps need Claude Desktop open.